Visier appears in the Claude marketplace, at claude.com/marketplace/plugins/visier, as an integration that a user can add to Claude. Its one-line description reads "Find people, productivity and business impact insights." The page carries an "Add to Claude" link. The insights come from the people and work data that a user has in Visier, and a Vee subscription is required.